The HIPAA-ready configuration adds a condition to moving Claude Design projects into Claude. According to Anthropic's December 1, 2026 changelog entry, organizations with this configuration can move projects once an Owner turns on both Artifacts and Design. The organization's business associate agreement (BAA) does not cover moved projects or design systems, so protected health information (PHI) has to stay out of them.